**Prerequisites of the self-hosted end-to-end test recipe in Claude Code**

The end-to-end test recipe for Claude Code self-hosted environments (public beta, Team and Enterprise plans) makes two assumptions. An environment and a runner must already be set up, and the CI job must start the runner process on the same host as the test script. The shared host matters because a Stop hook on the runner saves each turn's final reply into a local file, which the script then reads. Test runners that live on separate infrastructure are a different case, known as remote test runners.